**Q: Only the hardest steps of my Claude Managed Agents job need a stronger model. What config lets the agent ask one for guidance while it keeps working?**

Enable an advisor, a model that the session's primary thread (the session-level event stream of the agent that the session runs) can consult mid-turn. It's a setting of its own in the `multiagent` block and doesn't belong in `predefined_agents`:

```json
{
  "multiagent": {
    "type": "multiagent_20261001",
    "advisor": { "type": "enabled", "model": "<model id>" }
  }
}
```

Replace `<model id>` with the model you want consulted. Only the primary thread can use the advisor, and consultations are billed at the advisor model's rates. Managed Agents is in beta under the `managed-agents-2026-04-01` header, and advisor models aren't available on Amazon Bedrock.